**I've been keeping my terminal open all afternoon so the sessions I dispatched don't die. Is that necessary?**

It isn't. Background sessions in Claude Code aren't tied to any terminal, because a separate supervisor process runs them. You can close agent view (the research-preview screen from `claude agents`), close your shell entirely, or start a new interactive `claude` session, and the work you dispatched continues. The next time you run `claude agents`, the sessions reappear in the list.

The machine itself is a different matter: shutting it down still stops running sessions.